The `cma-sandboxes` Helm chart for Claude Managed Agents (beta) installs from Anthropic's public registry, with your settings saved in `cma-values.yaml`:

```bash
helm install cma \
  oci://us-docker.pkg.dev/anthropic-public-registry/sandboxes/charts/cma-sandboxes \
  --version 0.1.2 \
  --namespace cma \
  -f cma-values.yaml \
  --wait
```

This command installs chart version 0.1.2 as a release named `cma` in the `cma` namespace. When it finishes, run the preflight check that the install guide in the `anthropics/anthropic-cli` GitHub repository describes.